Code review at a museum audio-guide company flags two things in a setup script: it assembles the project's ARN from pieces, and it runs with whichever teammate's credential is at hand. The script connects a museum's project on Amazon Bedrock to the museum's record at Anthropic.

Both need fixing for Enterprise Frontier Safeguards (EFS). Linking a Bedrock project to a user profile, which identifies the end customer to Anthropic, is a beta request that needs a credential belonging to an Organization Admin:

```text
POST /v1/user_profiles/{profile_id}/providers/aws/bedrock_workspaces
anthropic-beta: user-profiles-bedrock-workspaces-2026-10-21
```

The profile's `uprof_` ID goes in the path. The body has two fields. `workspace_arn` is the project's ARN exactly as AWS returned it, so the script should pass the stored value. `application_token` is the project's application token, which lasts about an hour. A successful response has an ID that starts with `bewo_`.